Cache hits in Claude prompt caching, meaning retrievals of previously stored prompt content, have a per-model price in USD. Claude Fable 5.2 and Claude Mythos 5.2 charge $0.20 per million tokens. Claude Fable 5.1 and Claude Mythos 5.1 charge $0.25. On Claude Opus 5.6 and Claude Opus 5.5 the price is $0.20, and on Claude Sonnet 5.6 and Claude Sonnet 5.5 it is $0.10. These prices apply to the named models only, since the hit rate differs across the lineup.